The Todoist plugin for Claude includes three comment tools and two section tools. The comment tools are `add-comments`, `find-comments` and `update-comments`. The section tools are `add-sections` and `find-sections`. Comments and sections therefore both have an add tool and a find tool, but among the 24 tools on the plugin's Claude marketplace listing, only comments have a matching tool whose name starts with `update-`.